**Q: When I attach a file to a message in a Claude Desktop SSH remote session, it gets wiped from the server once the session's over, yes?**

No, it stays. Files that you attach to a message are stored on the host, in the SSH user's home directory, at this path:

```
~/.claude/uploads/<session-id>/
```

The `<session-id>` part identifies the session that the attachments belong to. These files are not removed when the session ends. If you attach a log file during Monday's session, for example, closing that session leaves the file in its folder under `~/.claude/uploads/` on the host.